A new workspace is ready for a planetarium's show-script generator, and its developer has an Azure key listed as **Connected** in the Claude Console. She wants the workspace to start using that key, with evidence that it does.

On Claude Platform, a customer-managed encryption key (CMEK) must be attached to the workspace:

1. Pick the workspace from the dropdown menu at the top of the Data retention page.
2. Select the key under **Encryption key** and click **Save**.
3. Tick the checkbox confirming you have read the CMEK documentation, then click **Confirm**.

The Console responds with **Workspace settings updated.** After the key takes effect, Anthropic's calls to it appear in the cloud provider's audit log, which in Azure requires a vault diagnostic setting for the `AuditEvent` category.

Attachment is permanent: the key can't be removed or replaced, and deleting it makes the protected data unrecoverable by Anthropic.